**Reading the formula `(N + 1) × R × $X`**

`(N + 1) × R × $X` estimates what a whole eval hill-climb loop on a Claude-powered app will cost. N is the number of planned rounds, and the added 1 is the baseline run. R is the number of reps. $X is the cost of one pass over the eval at one rep, and it should come from real numbers, not a guess. Present the total when the user asks about cost or gives a budget, then agree on a spending ceiling.